Virtual Agent Knowledge Base Sync Pipeline is a use case in the partner-built Zoom plugin, a Claude plugin for planning, building and debugging Zoom integrations that is kept in the GitHub repository anthropics/knowledge-work-plugins. The flow is meant for cases where knowledge content lives outside Zoom and must stay synchronized for Zoom Virtual Agent responses. Its file sits in the plugin's `skills/general/use-cases` folder.